**Worked example: from a ten-cent pause to a finished brief in Claude Managed Agents**

The Claude Cookbook's budget walkthrough runs a `market_analyst` agent, with the model defaulting to `claude-sonnet-5-5`, that researches observability vendors and writes `/mnt/session/outputs/brief.md`. It uses the Python SDK (`anthropic>=0.121.0`) with `BETAS = ["managed-agents-2026-04-01"]`. The session's budget, an enforced cap on list-price token cost, started at ten cents, and the session paused with `budget_reached`.

The first `sessions.update` call tried a cap of one cent and failed with a 400. A cap at or below what a session has spent is always refused, since `max_list_cost` must remain above the consumed list cost, and this keeps an update from trapping a session behind its own past spending. The second call set $5.00 and succeeded.

Reopening `client.beta.sessions.events.stream(session.id, betas=BETAS)` showed the rest. A `session.status_running` event announced the resume. A long run of `agent.tool_use` events followed, including `web_search`, `web_fetch` and two `write` calls. Finally `session.status_idle` arrived with `stop_reason.type` equal to `end_turn`, the sign of a completed turn. The final list cost was $1.83.

The brief's text came out of the session's event log, where each `write` tool call records its path and content. Here `client` is `anthropic.Anthropic()` and `session` is the finished session.

```python
brief = ""
for ev in client.beta.sessions.events.list(session.id, limit=1000, betas=BETAS):
    if (
        ev.type == "agent.tool_use"
        and ev.name == "write"
        and ev.input.get("file_path", "").endswith("brief.md")
    ):
        brief = ev.input["content"]
print(brief[:1500])
```

The loop never breaks on a match. Each later write to `brief.md` overwrites the variable, so any revision by the agent replaces the earlier version.